About 3 of every 10 responses included thinking even though no request specified a thinking setting, since the model's default applied. The dollar amounts from those runs are three-run means, derived from the usage fields each response returned and priced at list rates: $0.20 USD per million tokens read from the cache and $2.50 USD per million written. Those rates are Claude Sonnet 5's, and the cache read price varies between models. This is the pricing method of Anthropic's input trimming and context lifecycle measurement, run August 19, 2026.